How does a team run the summarizer agent it just applied from `agents/summarizer.md`?

```bash
ant apply agents/summarizer.md
```

This command, which needs `ant` CLI version 1.30.0 or later, creates the agent as a Claude API resource and records its ID in the lockfile `claude-lock.json`. After an edit to the file, the same command updates the agent. To put the agent to work, whether newly created or updated, the team uses an SDK or the command line to start a Claude Managed Agents session.